Someone who wants to handle personal finances through Claude can find a plugin for that job in the Claude marketplace. The plugin is called Era Context. Its one-line summary reads "Manage your personal finances using Claude", and its tool list includes `accounts__check_account_balance`, `insights__analyze_spending` and `transactions__list_transactions`. The marketplace page for it is claude.com/marketplace/plugins/era-context.